PR Steward, Anthropic's agent for open GitHub pull requests, works in three steps. It first picks up a problem on GitHub, which can be a failing check, a review comment, or a merge conflict. It then works on that problem in a cloud session. Finally, it reports back on the pull request, where its commits and replies appear. PR Steward is in public beta on Claude's Team and Enterprise plans.